Olga inherited an older identity provider (IdP) at an insurance company. When she tests sign-in to the Claude apps gateway, the IdP refuses the authorization request, and its logs object to a code challenge being sent for this client.

That challenge is PKCE (Proof Key for Code Exchange). The gateway sends a PKCE challenge using the S256 method on every authorization request by default, because `use_pkce` in the `oidc` block of `gateway.yaml` defaults to `true`. Most deployments never touch the field.

Olga's situation is the only one in which it should be switched off: the IdP rejects PKCE for this confidential client.

```yaml
oidc:
  use_pkce: false
```

Using `extra_auth_params` would not have worked for her, since PKCE is among the gateway-managed parameters that field cannot override.